Three supporting files answer common needs during plugin customization. For query patterns that turn up an organization's tool names and values in knowledge MCPs, the file is `references/search-strategies.md`. To learn how MCPs are discovered, which keywords map to which category and where config files are located, the file is `references/mcp-servers.md`. A sample of a fully configured `.mcp.json` is in `examples/customized-mcp.json`. All three are resources of cowork-plugin-customizer, a skill that Anthropic publishes in the knowledge-work-plugins repository.